**CI run ended with the scan unresolved. How does the next run pick it up?**

*Our Plugins API release pipeline on Claude Platform is fully set up. Last night's build is blocked by its content scan, and two more commits are queued.*

Have the later run skip the upload and begin at the step **Check the new version's scan**, using the version ID you kept from last night.

Members aren't affected while you wait: the plugin is pinned by this point, so they keep the served version. Your queued commits can still be uploaded, and any upload you make goes in as the next build. Once you promote a later build, stop checking the blocked one.